The post-earnings model update workflow, which starts in Claude Cowork, divides responsibility between Claude and the user. Claude handles the data pull and the cross-referencing of the earnings release and call transcript against the financial model. The user makes the call on what moves. Claude's flags, meaning its notes on forecast misses and unsupported assumptions, are reviewed before anything changes. One way to set this up is to end the Cowork prompt with "Show me the flags before I touch anything."